An AI agent that needs Vuetify documentation, APIs or bins can get them from a hosted server that speaks the Model Context Protocol (MCP). On the Claude marketplace, that server is summarized in one line, "Official Vuetify docs, APIs, and bins for AI agents," and is presented as the official one for the Vuetify ecosystem. Its name is Vuetify MCP.